A developer's own tools won't match the speed of those in Anthropic's evaluation harness, and tool speed is part of how long an agent takes. For that reason, results for the elapsed-time clock on Claude Opus 5.5 are given as ratios instead of minutes. On DRACO, a deep research benchmark, the single agent without the time changes made about twice as many requests, and the team about a third more. Each request was slowed by an internal tool-use safety check absent from customer Claude API requests, so the DRACO savings are probably a little overstated.